`client.messages.create(...)` in the Claude API Python SDK (latest version) goes inside a `try` block whose `except` branches run from narrow to broad. The first branch matches a single error code, the second matches any other 429, the third matches a failure with no response, and the last matches all remaining error responses.

```python
client = anthropic.Anthropic()

try:
    client.messages.create(
        model="claude-opus-5-6",
        max_tokens=1024,
        messages=[{"role": "user", "content": "Name three rivers."}],
    )
except anthropic.EnforcedSpendLimitReachedError as e:
    print("Spend cap:", e.api_message)
except anthropic.RateLimitError as e:
    print("Other 429:", e.request_id)
except anthropic.APIConnectionError:
    print("No response")
except anthropic.APIStatusError as e:
    print(e.status_code, e.type)
```